An audiovisual integrator is writing a tool that shows a client's H.323/SIP video devices in Zoom and lets technicians edit them. She assumes the write permission covers listing too, and checks before relying on it.

The classic-scopes reference in the partner-built Zoom plugin for Claude (anthropics/knowledge-work-plugins) lists three classic OAuth scopes, or named app permissions, for these devices. `h323:read:admin` views all users' H.323 devices and is associated with List all H.323/SIP devices. `h323:write:admin` views and manages all users' H.323 devices, with Create, Update and Delete a H.323/SIP device; the List API is not among its associated APIs. `h323:master` views and manages a sub account's H.323 devices and has all four: List, Create, Update and Delete.

Going by those lists, her tool needs `h323:read:admin` for listing and `h323:write:admin` for editing.